A property-listing site writes descriptions with Claude Sonnet 5.5 and has just added Claude Haiku 5.5 as a fallback. Both share one request template, and each fallback request fails with a 400 `invalid_request_error`:

```text
"thinking.type.between_tools" is not supported for this model.
```

The template contains `thinking: {"type": "between_tools"}`, the value that turns off up-front thinking on Claude Sonnet 5.5. No other model on the Claude API accepts that type, so it cannot travel with a shared template.

The developer needs to send each model a thinking type that it accepts. For the Claude Haiku 5.5 fallback, thinking is turned off like this, at `high` effort or lower:

```json
{"thinking": {"type": "disabled"}}
```

The Claude Sonnet 5.5 requests keep `"between_tools"`.